Two half-written scripts sit in the repository of a library-catalog assistant that serves Claude to public libraries from Google Cloud: one to stop Google's data retention, another to stop data sharing. One request does both jobs.

Enterprise Frontier Safeguards (EFS, in beta) needs both settings off for Claude models in every linked project. Google's `setPublisherModelConfig` method turns them off for one model with this body:

```json
{
  "publisherModelConfig": {
    "claudeFeatureConfig": {"advancedAiEnabled": false},
    "dataSharingEnabledProvider": "MODEL_PROVIDER_UNSPECIFIED"
  },
  "updateMask": "claudeFeatureConfig.advancedAiEnabled,dataSharingEnabledProvider"
}
```

The `updateMask` names the same two fields that `publisherModelConfig` sets. Because a request covers a single model, the team repeats it for each project, model, and endpoint where either setting is on. A missed one matters, since Anthropic can then retain that project's requests outside the platform's bucket. Organizations in the Cyber Verification Program check with their Anthropic account team before sending it.